The **Steward** option controls when Claude's PR Steward starts in a repository. Find it at **Organization settings > Claude Ship** by clicking **Edit** beside the repository, which requires the Owner role or the Claude Ship Admin permission. For pull requests from a bot listed in `.claude/skills/steward/SKILL.md`, it must be **On** or **On (including drafts)**, whether PR Steward starts by itself or because someone asks. Either choice has a wider effect: PR Steward also starts by itself on people's eligible pull requests in that repository.